The per-server connection allowance for self-hosted Claude Managed Agents is 29 on Docker Compose and 58 on Kubernetes. Set it before your servers leave PgBouncer transaction mode, which they must do ahead of an upgrade to 0.20.0. The allowance has to exist in the database and in any pool. Once it is in place, switch to either a direct connection or PgBouncer session mode.